**`body=` on the low-level request methods**

`body=` is an argument of the low-level `client.get`, `client.post`, `client.put`, `client.patch` and `client.delete` methods in the Anthropic Python SDK. In version 1 whatever it receives is always serialised as JSON. The `0.x` releases tolerated `bytes` there and emitted a deprecation warning, but that behaviour is gone. Raw payloads now use `content=`, which additionally accepts iterators for streaming uploads.

```python
# Before
client.post("/v1/example", body=b"raw payload", cast_to=httpx.Response)

# After
client.post("/v1/example", content=b"raw payload", cast_to=httpx2.Response)
```